**Q: How does tres-wallets-upload know which wallets are already in Tres? Any size limit?**

It queries Tres, and the limit is 200. For batches of up to 200 wallets, this skill from the TRES Finance plugin for Claude Code has Claude run a GraphQL query with the batch's addresses:

```graphql
{
  internalAccount(identifier_In: ["addr1", "addr2", ...]) {
    results { id name identifier parentPlatform }
  }
}
```

Claude then builds a lookup whose key joins the lowercased address (`identifier`) and the uppercased network (`parentPlatform`):

```
key = identifier.toLowerCase() + "|" + parentPlatform.toUpperCase()
```

A row whose key matches a result is treated as an existing wallet. For batches over 200 wallets, the skill tells Claude to skip the API check and show a note in the preview.